**Q: We removed our server-managed settings so the `policyHelper` in `managed-settings.json` would take over. Do users have to relaunch Claude Code before it kicks in?**

On Claude Code 2.1.257 (September 1, 2026), they don't. The case it changed is a `policyHelper`, defined in MDM or `managed-settings.json`, that is shadowed at launch because cached server-managed settings are still present. Earlier, the helper waited until the next launch. After the change it runs, or Claude Code exits, as soon as the settings fetch reports that the server-managed settings were removed.

If you need to troubleshoot, check `/status`. That release also started showing policy helper refresh failures there, and helper timeouts began to be reported as timeouts.